`registry.modelcontextprotocol.io` is the address of the hosted, official MCP Registry, the open catalog and API for publicly available Model Context Protocol (MCP) servers. The MCP Registry Working Group is responsible for this service: operating it, keeping it reliable, and evolving it over time. That responsibility explicitly covers uptime, monitoring, and incident response for the hosted registry.